**Our controller figures that workpapers built with the audit-support skill in Anthropic's finance plugin count as audit advice and can go out without review. Is that right?**

No. The audit-support skill assists with SOX compliance workflows and states that it does not provide audit or legal advice. It calls for qualified financial professionals to review every testing workpaper and assessment. It also cautions that "significance" and "materiality" depend on context and are ultimately assessed by auditors, so the final judgment on those concepts does not come from the skill. Its stated purpose is to help professionals create and evaluate effective internal controls and the documentation that audits require.